**Q: I've set up a few Claude Managed Agents through Amazon Bedrock. What URL do I call to see all of them?**

Send a `GET` request to `/anthropic/v1/agents` on the Bedrock host for your AWS Region. This is the List Agents endpoint for Claude Managed Agents on Amazon Bedrock, which is in beta. The full address has this form:

```
GET https://bedrock.$AWS_REGION.amazonaws.com/anthropic/v1/agents
```

Replace `$AWS_REGION` with the Region you work in. Note that the path begins with `/anthropic`, so `/v1/agents` alone isn't the documented route. A successful call returns status 200 with a `data` array of agents and, when more results remain, a `next_page` cursor for fetching them.